**`/mcp` for checking a server's skill list**

`/mcp` is the command entered at the Claude Code prompt to check the skills that an MCP server lists. After entering it, select the server, for example **docs**, and look for two items: **Protocol** 2026-07-28, which is the MCP revision needed to serve skills, and **View skills**. Entries that were dropped from the list are named in the debug log. The test procedure starts Claude Code with `claude --debug=mcp`.

```text
/mcp
```